**Q: When refreshing an MCP webhook subscription, do I need logic to detect whether it's still alive before deciding to send a cursor? I don't want to disturb delivery.**

No detection is needed. The Model Context Protocol (MCP) Events extension (SEP-3415, created 2026-10-05, status Final) gives webhook clients a single rule: always pass the last persisted cursor on every `events/subscribe` refresh.

Cursors (opaque position markers) arrive in delivery payloads and in subscribe or refresh responses. Both have the same semantics, so persist whichever you received most recently.

If the subscription is live, your cursor is at or behind the server's in-flight position, the server treats it as a no-op, and delivery continues uninterrupted. If the subscription lapsed or the server restarted, it becomes the replay point, honored for event types backed by a durable upstream.